**Worked Example: Preparing a Churn Report with the Informatica Plugin for Claude**

An analyst plans a churn report and has the Informatica plugin from the Claude marketplace, which offers governed catalog discovery for Informatica Intelligent Data Management Cloud. The plugin checks ownership, certification, sensitivity and applicable policy, and it gives safe-usage guidance grounded in catalog metadata before any data is queried. The sequence below strings together the listing's example prompts in one possible order.

The analyst starts with definitions, since the report should use the company's agreed meaning of a subscriber. The prompt is: "What does 'active subscriber' mean in our business glossary, and which datasets implement it?"

Next comes the choice of sources. The analyst writes: "I want to build a churn report. Which certified datasets should I use and what usage restrictions apply?" This asks for safe-usage guidance on the project as a whole.

If the report is also to show revenue, a third request covers both certification and ownership: "Find certified tables with customer revenue data and tell me who owns them".

A last check concerns a single field. Before touching it, the analyst asks: "Is the customer_email column in the billing schema classified as sensitive, and what policies apply to it?"

All four requests concern catalog metadata, and the analyst makes them before running any query on the data itself.